`INVALID_PARAMETERS`, `INVALID_OPERATION` and `INTERNAL_ERROR` are the three `error.type` values that the Zoom plugin's Video SDK for Web guide handles when `client.join()` throws. The guide reads the first as invalid join parameters, the second as a duplicate operation and the third as the service being unavailable. Inside a `switch (error.type)` block, the cases look like this:

```javascript
case 'INVALID_PARAMETERS':
  console.error('Invalid join parameters:', error.reason);
  break;
case 'INVALID_OPERATION':
  console.error('Duplicate operation:', error.reason);
  break;
case 'INTERNAL_ERROR':
  console.error('Service unavailable:', error.reason);
  break;
```